A startup founder is building an agent that navigates websites using Anthropic's API. He notices that Anthropic released its own browser tool to a small group first, and he wonders why, and whether outside builders like him gain anything from it.

When Anthropic announced the Claude in Chrome pilot on August 25, 2025, it said it wanted real-world feedback from trusted partners on three things: uses, shortcomings and safety issues. That feedback would let it build robust classifiers, which are systems meant to detect suspicious instruction patterns and unusual data access requests, and teach future models to avoid undesirable behaviors. The stated aim was for browser safety to keep pace as capabilities advance. The founder's second question was addressed too: Anthropic said that by solving the safety challenges it could better protect Claude users and share what it learned with anyone building a browser-using agent on its API.